**`ANTHROPIC_DEFAULT_MODEL` in Claude Code**

`ANTHROPIC_DEFAULT_MODEL` is the environment variable that sets the model new Claude Code sessions start on by default. It requires Claude Code v2.1.236 or later. Its name resembles `ANTHROPIC_DEFAULT_OPUS_MODEL` and `ANTHROPIC_DEFAULT_SONNET_MODEL`, but those pin the model IDs behind the `opus` and `sonnet` aliases, which is a different job. On macOS, Linux or WSL, export it before launching; the value shown is a placeholder.

```bash
export ANTHROPIC_DEFAULT_MODEL="your-model"
claude
```